Midway through his first chat with an agent he just created, a product manager closes the browser tab by accident and assumes the exchange is gone. In Act 1 of Anthropic's Research Desk workshop (anthropics/cwc-workshops), it isn't. The reply from the head of research, the agent he chats with on the Desk tab, streams in from a Claude Managed Agents session that lives at Anthropic, not in the browser. When he reopens the tab, the conversation is still there. The session is an event log: his messages are appended as `user.message` events, and the app reads the session by streaming its events. The workshop invites participants to try closing and reopening the tab, and it calls that durable event log "the whole workshop in miniature."